`listContacts` and `createContact` are the Zoom Contact Center API operations that list and create the contacts of an address book, using GET and POST on a path nested under that book's ID. A single contact is read with GET, updated with PATCH or deleted with DELETE once `{contactId}` is added. The Zoom plugin's Contact Center inventory gives them as follows:

```
GET    /contact_center/address_books/{addressBookId}/contacts              listContacts
POST   /contact_center/address_books/{addressBookId}/contacts              createContact
GET    /contact_center/address_books/{addressBookId}/contacts/{contactId}  getContact
PATCH  /contact_center/address_books/{addressBookId}/contacts/{contactId}  updateContact
DELETE /contact_center/address_books/{addressBookId}/contacts/{contactId}  contactDelete
```